Jira, Notion, Slack and GitHub are the four tools named as connections for a Claude-powered autonomous software engineering platform on the Claude Marketplace, and the listing indicates that other tools connect as well. A team choosing where to run the platform can deploy it locally, in the cloud, in CI/CD pipelines or elsewhere. The platform is Factory, whose agents, called Droids, use context from repositories and connected tools.